Creating, editing, and deploying ServiceNow applications through Claude, with the Fluent SDK as the tool for the work, is the stated purpose of one plugin in the Claude marketplace. That plugin is called ServiceNow SDK. A user looking for it will find the listing at claude.com/marketplace/plugins/servicenow-sdk, which names all three actions in its opening line.